Getting a commerce agent to deployment per `docs/deployment.md` in anthropics/commerce-agents takes three earlier steps. A new project begins with `/scaffold-commerce-agent` and then wires the stubbed backend methods, while a project with a running agent begins with `/review-commerce-agent` and its converted rows. Next, `/add-commerce-flow` is run once for each flow in the v1 index. Then `/author-commerce-evals` builds the evals, which are re-recorded whenever a prompt, skill or runtime changes. This order is the path in the README of the commerce-builder plugin for Claude Code.